Expiration dates apply to Console Admin API keys (`sk-ant-admin01-...`), while Compliance Access Keys (`sk-ant-api01-...`) are not created with one. Once an Admin API key's date has passed, the Claude Compliance API rejects it with status 401, type `authentication_error` and the message `API key has expired.` The fix for an expired key is to create a new one.